**How an SSH Code session authenticates under in-app AWS sign-in**

A Code session that Claude Desktop on 3P, the third-party inference deployment, runs over SSH on a Linux or macOS host signs in with an AWS profile belonging to that host. Under in-app AWS sign-in, where users authenticate through IAM Identity Center inside the app, the host's profile uses the same account and role that the administrator configured, the role being the value of `inferenceBedrockSsoRoleName`. Every user creates such a profile on the host. A host without a browser is no obstacle, because the setup command works without one:

```
aws configure sso --use-device-code
```